**Suppose I typo a name in a `tool_removal` block, say `get_wether`. Does the Claude API silently skip it?**

No, the request fails. When a `tool_addition` or `tool_removal` block references a name that isn't declared in the `tools` array, you get a 400 error. On the Claude API, the error carries `error.details.error_code` set to `tool_reference_unresolved`, which your error handling can check for.

To fix it, make the `name` in `{"type": "tool_reference", "name": "..."}` match a declared tool, here `get_weather`. Both block types are part of mid-conversation tool changes, a Messages API beta that uses the `inline-tools-2026-09-15` or `mid-conversation-tool-changes-2026-07-01` header on models such as `claude-opus-5-6`.